An administrator at a veterinary booking company has created an encryption key in the company's own key management service and wants its Claude Platform workspace to use it. The attach step is refused with this message:

```text
CMEK keys can only be attached to workspaces in this organization that have inference data retention enabled.
```

CMEK stands for customer-managed encryption keys, the feature the administrator is setting up. The message points to a retention setting. It appears when the organization uses legacy zero data retention (Legacy ZDR), and a customer-managed key needs a workspace that retains data.

The order of steps matters here. The administrator first switches the workspace to **Standard data retention**, and only afterward attaches the key to it.